**An already-aborted signal on a streaming request**

Passing a signal that has already been aborted into a streaming request makes the Anthropic TypeScript SDK throw an error right away. This behavior was introduced on 2023-07-22 in version 0.5.8. It concerns the case where the signal is in the aborted state at the moment it is handed to the request through the client's `signal` request option.